Giving an existing shopping or merchant agent one more flow takes a skill, the tools that skill calls, and some eval cases to test it. The Claude Code plugin shipped with the open-source Claude for commerce blueprint covers all three in a single command, which brings over the skill, connects the tools, and authors the initial cases. In Claude Code, that command is:

```
/add-commerce-flow
```